**Which Claude content blocks stream in pieces and which land all at once?**

*Experienced with SSE, new to the Messages API. I want the rule before I write my block buffer.*

Every streamed block opens with `content_block_start` and closes with `content_block_stop`. Between them you get any number of `content_block_delta` events, and zero is a valid number. These blocks arrive whole, without deltas:

- `redacted_thinking` blocks, unless you ask for token estimates
- server tool results, such as `web_search_tool_result`
- the `fallback` block at each model boundary of a server-side fallback

Key your buffer on each block's `index`, because that value is the block's position in the `content` array of the final Message. Don't wait for a first delta before creating the buffer entry.